**Connect** and **Test again** are the buttons on a connector's claude.ai test page, and every click of either one brings up the **Continue with Claude** dialog box from the signing in with Claude beta. Running tests there doesn't trigger a review by Anthropic. The test page should come first in your rollout, because after Anthropic turns on the dialog box you can't restrict it to testers.